Governance is the Claude Enterprise rollout decision about customization. Besides the administrator who holds the Owner role, it involves those who own change management and enablement, such as an AI Center of Excellence. The security lead joins as well if the governance posture is not the Owner's alone to set. These participants need the Owner to present the governance posture options and explain what each option asks of members.